A process planner sees two bores of similar size on a drawing. One can be cut any ordinary way, while the other has to be reamed because of its limits. A third feature shows no limits at all. She needs the part description to capture both differences.

The geometry estimate contract in the claude-for-manufacturing plugin (anthropics/claude-plugins-official) gives each feature row a required boolean, `tolerance_driver`. It is true where the tolerance, not the geometry, decides the process. The contract's examples are a reamed bore, a KC (key characteristic) and a flatness callout, so her reamed bore is marked true.

For the third feature she first checks the general notes. `tolerance` may be null only where the drawing gives none and no general note applies, and the feature then goes on `unreadables`, the list of what could not be read.